Before building a parity judge (one harness run against both old and new code) with the Claude Code Migration Kit, a team needs the results of the feasibility gate in hand. The verdict must be signed off, and the call #3 census must show which tests reach the public surface versus which import internals. The Model plan approved at that gate supplies the value for `[reviewer model]`, and the migration's destination fills `[target language]`. Those two inputs and two placeholders belong to `prompts/00b-judge-setup.md`.